**Q: Sessions in my app run past midnight, and users switch branches. How does Claude learn the new values if the start of the conversation is frozen?**

Through the user message you're about to send. On Claude models with preserved thinking, build `system` and the first message one time and resend them unchanged, since editing them can invalidate later thinking. The updated value gets a text block of its own, positioned after any tool results:

```json
{
  "role": "user",
  "content": [
    { "type": "text", "text": "Environment update: the current branch is now release-2." },
    { "type": "text", "text": "Run the tests again." }
  ]
}
```

Dates, files, and other context follow the same pattern. Mention a value only when it changes, and leave that block in the history on later Claude API requests.